The automatic system prompt text for the Claude API memory tool (`memory_20250818`, which stores files under `/memories` through your application) covers saving as well as reading. While Claude works on the task, it is told to record status, progress and thoughts in memory. The text closes with a warning that the context window might be reset at any moment. The API inserts these lines when the tool is in the request's `tools`:

```text
   - As you make progress, record status / progress / thoughts etc in your memory.
ASSUME INTERRUPTION: Your context window might be reset at any moment, so you risk losing any progress that is not recorded in your memory directory.
```